Initial app scaffolding, UI design and code generation are the tasks for which user prompts get routed to Claude on Base44, a platform that creates apps from natural language. Setting up this connection took only a few hours: Anthropic's case study says the integration was done through the API, with Claude placed directly into the multi-model pipeline that Base44 runs.